On a radio station's tunnel page in claude.ai, a contractor notices the words **Beta token**. He was hired to find out why Claude can't fetch the playlist schedule, and he wonders whether the usual diagnostic commands fit this install.

That label marks a research preview MCP tunnel. Any one of three signs on the tunnel's page identifies one: a **Beta** badge, **Beta token**, or the absence of a **Connect tokens** section.

For such a tunnel, the Claude Enterprise checks (the connection check, the tool-call test and failure tracing) apply only on release 3.0.0 or later, so the contractor needs to know the installed release first. At 3.0.0 or above, he can run the checks as written. Below it, he has two options: follow "Upgrading from research preview", or contact the station's Anthropic account team.